`read:plugins` and `write:plugins` keys are confined to the organization they were created in: they read and write only there. On the Plugins API for Claude Enterprise, broader reading comes from two other scopes. A `read:org_audit` or `read:compliance_org_data` key created for all linked organizations can also read any organization linked under the same parent organization, if that organization has access to the Plugins API.